On a contract-drafting tool, a click on one subagent should open a detail panel: which agent configuration it is running, what state it is in, which parent it belongs to, and how much it has consumed.

One call in Claude Managed Agents (beta) supplies that panel. In a multiagent session, each subagent has its own event stream, called a session thread. The GetThread operation retrieves one of them:

```
GET /v1/sessions/{session_id}/threads/{thread_id}
anthropic-beta: managed-agents-2026-04-01
```

The returned thread carries five things the panel can use: an `agent` snapshot, a `status`, a `parent_thread_id`, `stats` and `usage`. The configuration area draws on `agent`, the state badge on `status`, the parent link on `parent_thread_id`, and the consumption figures on `stats` and `usage`. In the Python and TypeScript SDKs the method is `client.beta.sessions.threads.retrieve`; in Go it is `client.Beta.Sessions.Threads.Get`.